**In what order should I validate the Sign in with Claude callback?**

*My handler looks for `error` first and bails out early if it finds one. That seems like the sensible thing to do. Is it right?*

Move that check to the end. In the Sign in with Claude beta, your back end inspects every callback from `auth.claude.com` in this sequence, which confirms that the callback answers your request:

1. `state`, compared with the random value you stored when the sign-in began.
2. `iss`, the issuer, compared with `https://identity.anthropic.com/users`.
3. The presence of `error`.

Declined sign-ins carry `state` and `iss` too, so the sequence works for them as well. When either of those two values is absent or wrong, go no further and redirect the browser to an error page. The redirect matters because it keeps the one-time authorization code from lingering in the address bar.